**Code Review in Claude Code: What It Is and How It Works**

Code Review is a feature of Claude Code that Anthropic introduced on March 9, 2026. It examines pull requests (PRs), the proposed code changes that engineers submit for review before merging. Its purpose is to find, verify and rank bugs before they reach production, and Anthropic describes it as built for depth, not speed. The feature is generally available to organizations on Team and Enterprise plans.

Code Review sends a team of agents to each PR. The work begins when the PR is opened and has three parts. The agents look for bugs in parallel. They verify the bugs they find, which filters out false positives, meaning reported problems that turn out not to be real. They also rank the bugs by severity.

The output appears on the PR itself in two forms. A single overview comment, which Anthropic calls "high-signal," covers the review as a whole. In-line comments point to specific bugs.

One action is outside the tool's role: Code Review does not approve pull requests. Anthropic's announcement puts it this way: "It won't approve PRs — that's still a human call — but it closes the gap so reviewers can actually cover what's shipping." The agents supply verified, ranked findings, and a person decides whether the change is approved.